**Design note: an automatically graded eval set for a Claude RAG pipeline**

*Decision.* Favor many test cases scored automatically over a small set scored by people. A reference answer in the evaluation set of the Claude Cookbook guide "Retrieval augmented generation" (July 2, 2024) gives this advice for building Claude evals: a larger number of cases with automated grading is better than fewer cases with high-quality human grading.

*Mechanism.* The same guide's end-to-end evaluation shows one way to automate grading for retrieval augmented generation (RAG), where Claude answers from a knowledge base. A judge model works through 100 questions. It compares the pipeline's Generated Answer with the reference Correct Answer and emits `<content>` tags that wrap an `<explanation>` and an `<is_correct>` value of `true` or `false`. The verdict supplies the score, and the explanation records why the answer passed or failed.

*Time and tokens.* One recorded run used Claude 3 Haiku for generation and Claude 3.5 Sonnet as judge, and it moved at roughly 4 to 5 seconds per question. The evaluation is meant to mirror a production system and can take a while. Running it in full may hit rate limits, depending on usage tier, and the full end-to-end eval can be skipped to conserve tokens.

*Monitoring.* Accuracy is reported during the run, so progress is visible before all 100 questions finish. The recorded run printed 0.6750 after 40 questions and 0.6800 after 50.

*Caveat.* These numbers are specific to Claude 3 Haiku and Claude 3.5 Sonnet. Absolute values will differ on current models.